**Q: Got `"type":"gap"` on my MCP webhook. What do I do with it?**

Save the cursor it carries and treat it as notice that events were skipped. In the MCP Events extension (SEP-3415, 2026-10-05), the server sends this control envelope to the callback URL when it detects a gap between subscription refreshes:

```json
{"type":"gap","cursor":"<fresh>"}
```

The `cursor` is an opaque, server-defined position that lets a client resume. The client persists this fresh value and handles the envelope exactly as it would handle `truncated: true`, the extension's signal for skipped events. If your webhook endpoint is separate from the client, the endpoint MUST forward the `gap` envelope over the same channel it uses for events, so that the client sees it.